# What belongs on the agent and what arrives as an event in Claude Managed Agents

Managed Agents separates lasting configuration from the input of a single run. Both are handled through `client.beta` methods in the TypeScript SDK.

Lasting configuration lives on the agent object. The system prompt is passed as `system` when calling `client.beta.agents.create`. Custom tools, which are tools you define yourself, are listed in `tools` beside the built-in `agent_toolset_20260401`:

```typescript
const agent = await client.beta.agents.create({
  name: "Code Reviewer",
  model: "claude-opus-5-6",
  system: "You are a senior code reviewer.",
  tools: [
    {
      type: "agent_toolset_20260401",
      default_config: { enabled: true, permission_policy: { type: "auto" } },
      configs: [
        { name: "web_fetch", enabled: false },
        { name: "web_search", enabled: false },
      ],
    },
    {
      type: "custom",
      name: "run_tests",
      description: "Run the test suite",
      input_schema: {
        type: "object",
        properties: {
          test_path: { type: "string", description: "Path to test file" },
        },
        required: ["test_path"],
      },
      permission_policy: { type: "auto" },
    },
  ],
});
```

The `input_schema` for `run_tests` describes an object with one required string, `test_path`.

The input for a particular run comes afterward, as an event sent to a session with `client.beta.sessions.events.send`. A session begins with either a `user.message`, which carries content such as a text instruction, or a `user.define_outcome`, which carries a task description and a grading rubric. The two are alternatives and are never sent together as the kickoff.

Timing matters for observing the run. The stream from `client.beta.sessions.events.stream(session.id)` delivers only events that occur after it opens, so open it before sending the message.